**Is Claude's adaptive thinking eligible for ZDR?**

Yes, with one condition. Adaptive thinking is eligible for zero data retention (ZDR), but restrictions apply to Covered Models. Eligibility of the feature therefore isn't the whole answer: check whether the model you call is one of the Covered Models, and what the restrictions mean for it.

Adaptive thinking is the mode in which Claude determines for each request whether to think and for how long, without a token budget from you. In the Messages API you request it by setting `thinking` to `{"type": "adaptive"}`. The ZDR eligibility applies to the `/v1/messages` endpoint.